**How to assemble the init config for the Zoom Meeting SDK React Native wrapper**

These steps follow the Wrapper API Reference that ships in the Zoom plugin, a partner-built Claude plugin in Anthropic's knowledge-work-plugins GitHub repository. The reference covers init config, methods, join config and start config for the Zoom Meeting SDK React Native package. The init config is the object passed to `initSDK(config)`, and all seven of its listed fields are optional.

1. **Begin with the fields that carry no platform label.** There are three: the strings `jwtToken` and `domain`, and the boolean `enableLog`.
2. **For Android, consider `logSize`.** It is a number and the only field labeled Android.
3. **For iOS, consider three strings.** They are `bundleResPath`, `appGroupId` and `replaykitBundleIdentifier`.
4. **Call `initSDK` and await it.** The method returns a `Promise<boolean>`.
5. **Use `isInitialized()` for a later check.** It takes no argument and likewise returns a `Promise<boolean>`.

The full list of fields, where `?` marks a field as optional:

```ts
jwtToken?: string
domain?: string
enableLog?: boolean
logSize?: number                    // Android
bundleResPath?: string              // iOS
appGroupId?: string                 // iOS
replaykitBundleIdentifier?: string  // iOS
```

The two calls, with each variable holding the app's own value:

```ts
const initResult = await initSDK({ jwtToken, domain, enableLog: true }); // boolean
const initialized = await isInitialized();                              // boolean
```

This example sets only the three unlabeled fields. An Android build could add `logSize` to the same object, and an iOS build could add any of its three string fields.